Priyanka, a platform administrator at a logistics firm, wrote a script that loops over a list of paused keys and switches each one back on after a maintenance window. One entry on her list is the Admin API key that her team disabled at the start of the window.

That entry has to come out of the loop. Her script calls the Claude API's Enable API Key endpoint, `POST /v1/organizations/api_keys/{api_key_id}/enable`, which turns a disabled API key back on and sets its `status` to `active`. A disabled Admin API key is the exception: it can be turned back on only in the Console. Priyanka handles that key in the Console and leaves the ordinary disabled keys to her script. Any archived or expired keys on the list should go too, since they can't be turned back on.